When an application on the Claude API has Claude write a long document or a block of code as a tool parameter, the delay before the first piece of that parameter appears can matter. Latency-sensitive applications can reduce this delay by receiving the tool input as it is generated, with no server-side buffering and no JSON validation in between. The feature that provides this delivery is called fine-grained tool streaming.